Hikers ask a trail-conditions bot about several parks, and Claude opens a tab for each. The developer politely replies "Opened a new tab" in words, next to the tab data, and the Claude API refuses the request.

In the browser use tool (`browser_toolset_20260801`), successful `new_tab`, `switch_tab`, `close_tab`, and `list_tabs` results are rendered by the API from a structured `browser_state` block. Their `content` must be exactly that one block, with no text beside it. A `new_tab` result additionally needs exactly one `tab_opened` entry matching the active tab:

```json
"content": [
  {
    "type": "browser_state",
    "tabs": [
      { "tab_id": "tab-1", "title": "North Park", "url": "https://example.com/north" },
      { "tab_id": "tab-2", "title": "South Park", "url": "https://example.com/south", "active": true }
    ],
    "state_changes": [{ "type": "tab_opened", "tab_id": "tab-2" }]
  }
]
```

Any other shape returns `invalid_request_error`. Failed tab calls differ: they use `is_error: true`, text, and no block.